One of the random values in Sign in with Claude (Claude Platform, beta) appears in the authorization URL only as a hash. That value is the code verifier. The redirect to `https://auth.claude.com/oauth/authorize` includes its `S256` hash in the `code_challenge` parameter, while the back end keeps the original with the browser session until it trades the callback's code for an ID token. This mechanism is Proof Key for Code Exchange, or PKCE, and Sign in with Claude makes it mandatory with the `S256` method.